**I've been running experiments in GrowthBook for a couple of years. Someone told me the GrowthBook MCP Server only reads data out, so I'd still have to build flags and tests somewhere else. Is that the case?**

No, it does more than read. According to its Claude marketplace listing, the GrowthBook MCP Server lets AI assistants create feature flags and set up A/B tests in GrowthBook, the open source feature flagging and experimentation platform. It also lets them analyze experiment results and manage the experimentation workflow. You can do all four from your AI coding assistant. The tool list matches this: alongside retrieval tools such as `get_experiments`, the server has `create_feature_flag` and `create_experiment`.